Once Python code has a zero-argument function that returns a SPIFFE JWT-SVID identity token as a string, it can hand that function to the Anthropic Python SDK for Claude API authentication. The function is passed uncalled, together with the federation rule, organization, service account and workspace IDs, in an object imported from `anthropic`: `WorkloadIdentityCredentials`.

```python
import os
import anthropic
from anthropic import WorkloadIdentityCredentials
from spiffe import JwtSource  # py-spiffe

AUDIENCE = "https://api.anthropic.com"
jwt_source = JwtSource()


def fetch_jwt_svid() -> str:
    svid = jwt_source.fetch_svid(audience={AUDIENCE})
    return svid.token


credentials = WorkloadIdentityCredentials(
    identity_token_provider=fetch_jwt_svid,
    federation_rule_id=os.environ["ANTHROPIC_FEDERATION_RULE_ID"],
    organization_id=os.environ["ANTHROPIC_ORGANIZATION_ID"],
    service_account_id=os.environ["ANTHROPIC_SERVICE_ACCOUNT_ID"],
    workspace_id=os.environ.get("ANTHROPIC_WORKSPACE_ID"),
)
client = anthropic.Anthropic(credentials=credentials)
```